Mixed audio, per-user audio and share audio each reach a virtual speaker in the Zoom Video SDK for Linux through a separate callback. To tell whose audio a buffer holds, use `onVirtualSpeakerOneWayAudioReceived`, the only one of the three that also takes a user pointer. The mix comes through `onVirtualSpeakerMixedAudioReceived`, and share audio through `onVirtualSpeakerSharedAudioReceived`. A class overrides them by implementing `IZoomVideoSDKVirtualAudioSpeaker`.

```cpp
void onVirtualSpeakerOneWayAudioReceived(AudioRawData* data, IZoomVideoSDKUser* user) override { /* per-user */ }
void onVirtualSpeakerMixedAudioReceived(AudioRawData* data) override { /* mixed */ }
void onVirtualSpeakerSharedAudioReceived(AudioRawData* data) override { /* share */ }
```